After folding a returns subagent into a skill, an engineer at a bike shop's e-commerce team was torn between deleting the old subagent now and leaving it reachable as a fallback.

The single-agent-loop skill from Anthropic's single-agent-loop-kit does neither. It scores the system you would keep, so in the variant being run no model is offered the old path. That path is out of every prompt, tool list and list of targets that names it, for the main agent and for any other subagent. The old code and prompt files stay in the repo, unused, which makes a revert one step.

Once the person says keep, those files are deleted. The deletion must change nothing a model sees. If it would, the skill treats it as a change of its own, with its own variant.